**I want only GitHub's MCP server usable in Claude Code. Can't I just allow the server named "github"?**

Match it by URL instead, because a user can give any server the name "github". In Claude Code managed settings, `allowedMcpServers` is the allowlist for MCP servers:

```json
{
  "allowedMcpServers": [
    { "serverUrl": "https://api.githubcopilot.com/*" }
  ],
  "allowManagedMcpServersOnly": true
}
```

This entry admits the GitHub MCP server alone. Servers that users add don't load unless they match. Note the side effect: when the list contains only URL entries, every user-added stdio server is excluded too. The second key, `allowManagedMcpServersOnly`, makes your managed list the only MCP allowlist that applies.